**Tool blocks that stay truncated at the server maximum**

Requesting the server maximum with `tool_use_input_max_bytes=-1` or `tool_result_max_bytes=-1` on the Compliance API's Retrieve remote session messages endpoint cannot bring back tool arguments or results that are withheld; those blocks report `truncated: true` under any limit. The assistant's request, with its `id`, `name` and JSON-encoded string `input`, is a `tool_use` block. The reply is a `tool_result` block, which names the tool in `name`, points back through `tool_use_id`, flags errors with `is_error`, and drops non-text items from `content`.

```json
{"type": "tool_result", "name": "...", "tool_use_id": "toolu_01AbC...", "is_error": false, "content": [{"type": "text", "text": "..."}], "truncated": true}
```